Searching a tool's definition for the domains its embedded panel may contact, Farid finds nothing and concludes that the author forgot to declare them. He was looking in the wrong place.

For an MCP App, a tool that carries a UI widget, `csp` and `permissions` live on the UI resource rather than on the tool, as does `domain` when the resource declares one. The MCP Inspector CLI's `--app-info` option reads that resource for him, without calling the tool, and prints one JSON line, shown here expanded:

```json
{
  "hasApp": true,
  "toolName": "get_pros",
  "resourceUri": "ui://pros/view.html",
  "csp": { "connectDomains": ["https://api.example.com"] },
  "permissions": { "clipboardWrite": {} },
  "prefersBorder": true,
  "resourceMimeType": "text/html;profile=mcp-app"
}
```

In this example `hasApp` confirms that `get_pros` has an app, `resourceUri` identifies its UI resource, and `csp` lists `https://api.example.com` under `connectDomains`. The output also carries `permissions`, `prefersBorder` and `resourceMimeType`.